**Design note: where configuration lives in Claude Managed Agents**

Claude Managed Agents (beta) hosts stateful agents on Anthropic's side, with persistent agent configs and a sandbox per session. An application built on it has to follow one mandatory flow, written as Agent (once) → Session (every run).

The two halves have different lifetimes. An agent is created a single time and is afterward referenced by its ID. A session belongs to a run, so each run has one. Three settings sit on the agent and never on the session: `model`, `system`, and `tools`. In practice, agent creation belongs outside the per-run path, and the per-run path needs access to the agent ID.

The surface also requires a beta header, `managed-agents-2026-04-01`. SDK users get it without extra work, because the SDK sets it on all calls in these four groups:

- `client.beta.agents.*`
- `client.beta.environments.*`
- `client.beta.sessions.*`
- `client.beta.vaults.*`

A team starting fresh can have this structure scaffolded. In Claude Code, the bundled `claude-api` skill offers an onboarding subcommand:

```text
/claude-api managed-agents-onboard
```

It takes the form of an interview. The skill teaches the mental model of Agent configs versus Sessions, then drafts an agent config from a template, sets up environments and tools, and builds the session loop. The output is code that runs in your project's language. The once-versus-every-run rule is among the topics that the skill covers.